**Q: How would I make the Zoom warehouse export run by itself every night? And which dates does it pull?**

The usage reporting guide in the Zoom plugin for Claude schedules it with the `node-cron` package and the expression `'0 1 * * *'`, which runs at 1 AM daily. Each run subtracts 24 hours from the current time, takes the date part with `toISOString().split('T')[0]`, and uses that single date as both `from` and `to`. It passes them to `exportToDataWarehouse`, the guide's function that inserts meeting records into the warehouse, and logs the exported date.

```javascript
const cron = require('node-cron');

cron.schedule('0 1 * * *', async () => {
  // Run at 1 AM daily
  const yesterday = new Date(Date.now() - 24 * 60 * 60 * 1000);
  const from = yesterday.toISOString().split('T')[0];
  const to = from;

  await exportToDataWarehouse(from, to);
  console.log(`Exported data for ${from}`);
});
```